**Tunnel created, ID and domain copied. Still zero traffic reaching my private MCP servers from Claude. What did I skip?**

Probably one of two things. An MCP tunnel on Claude Platform (in research preview) routes traffic to MCP servers in your private network, but creating it in the Claude Console establishes no connectivity. First, the tunnel stack has to be running inside your network and dialed in with the tunnel token. Second, the tunnel needs at least one active CA certificate, since a tunnel without one cannot accept connections. Check both: a running stack doesn't help while the **Certificates** section of the tunnel's detail page has no active certificate, and a registered certificate doesn't help while nothing has dialed in.